**MCP Registry**

The MCP Registry is an open-source registry where an ecosystem of Model Context Protocol (MCP) servers is available. MCP servers are how applications make their tools and data available to AI agents and chatbots. Anthropic's October 31, 2025 article "What is Model Context Protocol?" points to the registry as the place to find such servers outside of Claude, whereas inside Claude they appear as Connectors.